**Configuration snapshots in Claude Managed Agents**

A snapshot of an agent's configuration is taken each time the agent is created or updated in Claude Managed Agents (beta). The snapshot covers `subagents.predefined_agents`, the list of saved agents that it can delegate to. Each referenced agent is resolved to a version at that moment and stays pinned there, so later changes to that agent's own definition don't reach the delegating agent. Entries in `workflows.predefined_agents`, the saved agents that a dynamic workflow can use, are pinned the same way. Both lists belong to the `multiagent_20261001` type, which isn't available on Amazon Bedrock.